**Does session cleanup touch the code on the server?**

Ines leads a firmware team whose repositories live on a remote machine and inside WSL on Windows laptops. Hearing that idle remote sessions will be deleted, she starts copying every project folder somewhere safe.

The copying isn't needed for this deletion. When Claude Desktop on third-party (3P) automatically deletes an SSH or WSL Code session, under `codeSessionRetentionIncludeSshAndWsl` set to `true` (version 18.19841.0 or later), every file on the host or inside the WSL distribution stays. That includes project files, worktrees, and Claude Code's own transcripts. What goes is the session and the app's copy of its conversation on the user's device.

By default, Claude Code keeps those transcripts at any age, though they can be given an age limit. A WSL distribution sits on the user's device, so a WSL session's conversation remains on that laptop.